**Q: We ship one desktop automation product on several platforms, using Claude Fable 5.2 and Claude Mythos 5.2. Is there a single computer use tool definition I can use for all of them, or do I need per-platform branches?**

One definition is enough. Both Claude Fable 5.2 and Claude Mythos 5.2 take the computer toolset wherever computer use is offered, and for Claude Fable 5.2 that includes Claude Platform on AWS:

```json
{"type": "computer_toolset_20260801"}
```

Branching would only become necessary if you kept the earlier `computer_20251124` tool, because these two models reject it everywhere except Amazon Bedrock. Claude Platform on AWS does not share that Bedrock exception. The older `computer_20250124` tool is rejected by both models on all platforms, so it can't serve as a fallback.